Two scripts at a sports statistics site pull scores out of match reports, and both pass `output_format` through the Python SDK. While the team migrates from Claude Opus 4.1 to Claude Opus 5.6 on a v1.0 or later SDK, one script crashes with a `TypeError` and the other keeps working.

The difference is what each script passes. The `output_format` parameter for structured outputs, which shape replies to a JSON schema, is deprecated. In Python SDK v1.0 and later, giving it a schema dictionary makes the SDK raise a `TypeError`. The crashing script does this, and its fix is to move the value to `output_config.format`.

The working script hands a Pydantic model to `parse()`. That form needs neither a code change nor a beta header, since the SDK sends it to the API as `output_config`. A Pydantic model passed to `stream()` works the same way.